Priya builds an internal question-answering tool for a hospital supply team and must decide what to store in her search index: whole table definitions or something smaller.

The Claude Cookbook's Text to SQL guide (September 23, 2024) indexes the schema one column at a time for Retrieval Augmented Generation (RAG), which sends Claude only the schema entries relevant to a question. Each column becomes an item with `text`, which gets embedded, and `metadata`, which searches return. In this Python code, `cursor` is a SQLite cursor that has just listed the table names, and `vectordb` is an instance of the guide's own `VectorDB` class:

```python
schema_data = [
    {
        "text": f"Table: {table[0]}, Column: {col[1]}, Type: {col[2]}",
        "metadata": {"table": table[0], "column": col[1], "type": col[2]},
    }
    for table in cursor.fetchall()
    for col in cursor.execute(f"PRAGMA table_info({table[0]})").fetchall()
]
vectordb.load_data(schema_data)
```

`load_data` embeds the texts with VoyageAI's `voyage-2` model.